**Moving a Claude Managed Agents agent to Claude Fable 5.2. It has `claude-opus-5-6` as advisor. Keep it?**

You can't. An agent running on Claude Fable 5.2 or Claude Mythos 5.2 accepts just two advisor models: `claude-fable-5-2` and `claude-mythos-5-2`. The advisor is the model the session's primary thread consults mid-turn, set in the `advisor` member of the `multiagent` block. When you move the agent to either of those models, change the advisor's `model` to one of the two accepted IDs:

```python
multiagent = {
    "type": "multiagent_20261001",
    "advisor": {"type": "enabled", "model": "claude-fable-5-2"},
}
```

Managed Agents (beta) validates the pairing of agent model and advisor model when the agent is saved, and an invalid pair returns a 400.